`meeting_token:read:live_streaming` and `meeting_token:read:admin:live_streaming` are classic Zoom OAuth scopes with the same description, "View live streaming meeting token information". Each is associated with one API, Get a meeting's join token for live streaming. They appear in the Meeting group of the classic scopes reference in the Zoom plugin for Claude, a partner-built plugin in anthropics/knowledge-work-plugins whose scope list is taken from Zoom's developer docs.